Claude Opus 5, Opus 5.5, Opus 5.6, Fable 5 and Mythos 5 can each advise any of the others in the beta advisor tool, which lets an executor model consult an advisor model mid-generation. A higher version number is not required: `claude-opus-5` works as the advisor for a Claude Opus 5.6 executor and for a Claude Fable 5 executor. Sonnet models, Haiku models and Opus 4.x models are not valid advisors for any of these five executors.